**The 4,096-character cut on reported URLs**

4,096 characters is the length at which the SDK cuts each URL that a browser driver reports to Claude. Beyond that cut, it only trims the ends and swaps line breaks and other control characters for spaces. No parsing takes place, so a `file:` path, the payload of a `data:` URL, and an embedded username or password are all passed along. In the browser toolset (beta in Anthropic's Python and TypeScript SDKs), this treatment applies to tab URLs, download URLs and the URL that the driver's `navigate` member returns.